Suppose a content moderation job reads 10 million tokens and writes 2 million, with no one waiting on the answers. At batch rates of $1 per million input tokens and $5 per million output tokens, the total is $20. At $1.50 and $7.50, the same job totals $30. Both sets of figures come from the Message Batches API, Claude's asynchronous processing option: the first set covers Claude Sonnet 5.6, Claude Sonnet 5.5 and Claude Sonnet 5, and the second covers Claude Sonnet 4.6.